**The API refused a plugin: what to look up**

A refusal when adding a plugin to a Claude Tag Bundle can come from the plugin itself, because a Bundle doesn't accept every plugin. For example, the Claude Tag API (beta, Claude Enterprise organizations only) can't add back some removed plugins, such as one limited to a group of members. To learn which plugins are allowed before sending an update, consult the Claude Tag Bundle rules and limits, which cover entry rules and limits as well.